**Quick reference card: the AWS KMS Create key wizard for Claude CMEK**

Keep this card beside the AWS KMS console when making a key for customer-managed encryption keys (CMEK), the feature through which Claude Platform or Claude Enterprise uses a key that your organization owns. Have your Claude CMEK key policy ready in a text editor.

**Before opening the wizard**

Any AWS commercial region will do, and `us-east-2` gives the lowest latency. The wizard is also optional: the AWS CLI can create the key, and a key that already lives in AWS KMS can serve once its key policy is replaced.

**Screen by screen**

| Screen | What to do |
|---|---|
| Configure key | Key type is Symmetric and key usage is Encrypt and decrypt. Under Advanced options, key material origin is KMS and regionality is Single-Region key. |
| Add labels | Type an alias, for example `anthropic-cmek`. |
| Define key administrative permissions | Select nobody. |
| Define key usage permissions | Select no key users and add nothing under Other AWS accounts. |
| Edit key policy | Click Edit and overwrite the entire policy with yours. |
| Review | Click Finish. |

**Why two screens stay empty**

The policy you paste already gives your AWS account full admin control and already grants the access that is needed, so there is nothing for those selection lists to add.

**What the logs will show later**

Every time the key is checked in Claude, four access-denied errors land in CloudTrail. That is normal, and you can filter them out.